Two agents power a pet-grooming salon's booking site, each on its own model. The same mid-session update, "no large-dog slots after 3 p.m.", goes through for the first agent and comes back as an error for the second.

The update is a `system.message` event, the Claude Managed Agents (beta) event that appends system-level context to a session. Not every model accepts it. When an agent's primary model does not support mid-conversation system injection, the API rejects the event with the validation error `model_does_not_support_mid_conversation_system`.

To find out which models qualify, the developer can look at the Managed Agents row in "Availability of mid-conversation system messages" in the Claude Platform documentation. The second agent's primary model has to be one that the row lists as supported before it can receive these events.